**Showing how programs perform and what participants say**

How well a program is performing and what its participants report back are the two topics that resonate with the people who deliver it. When a nonprofit asks Claude for charts centered on program performance and participant feedback, the audience those charts suit is staff and volunteers. An organization preparing a team update could write, "These slides are for our staff and volunteers, so highlight program performance and participant feedback," instead of reusing a deck designed for donors or grant officers.